A cooking creator asks Claude to help build a video from several generated scenes, to be delivered in 4K. She assumes each scene should be sharpened as soon as it is made and the pieces joined at the end.

The QuickDesign skill tells Claude to use a different order. The Topaz upscale, `topaz-video-upscale`, always runs after the final concat, the step that joins the segments into one file, and never on individual segments. The sequence has three parts: generate the segments at native resolution, concatenate them, then upscale the finished video once. The skill gives two reasons. Upscaling segment by segment wastes credits, and it can introduce quality mismatches between segments. For the cooking video, that means one upscale job on the joined file instead of one job per scene.